**I've used the Microsoft 365 connector for a while and usually just describe the file I want. This time Claude keeps missing a budget spreadsheet that I know exists. How should I rephrase?**

Give Claude precise identifiers instead of a description. Search by the exact filename, and if you're connected with a work or school account, name the specific SharePoint site that holds the file. For example, replace "find last year's budget sheet" with a request that quotes the spreadsheet's full filename and says which site to look in.

Naming a site applies only to work or school accounts, because a personal Microsoft account connects Outlook and OneDrive to Claude and doesn't include SharePoint.